In a C# provisioning job for a real-estate listing writer, new accounts are registered first and approved by a later step. When that later step fails, approved agencies are left half set up, so the developer wants a single call.

On Claude Platform, one request can create a user profile and mark it as eligible. Add two things to the create request:

- the beta `platform-efs-attestation-2026-11-05`
- the attestation field used to mark an eligible end customer: `PolicyAttestations` in C# and Go, `policyAttestations` in Java and PHP, and `policy_attestations` otherwise

In the SDK and the CLI, call the beta create method and pass that beta. The beta and the attestations are identical for Enterprise Frontier Safeguards (EFS) and for zero data retention (ZDR), so the same C# code path serves agencies getting either one.